Some settings of the Claude Managed Agents agent toolset are defaults, while others concern one tool only, and the Go SDK keeps the two apart. A default such as the permission policy is written in `DefaultConfig`. A choice about an individual tool, like disabling web fetch, is written as an element of `Configs`. These are sibling fields of the beta type `anthropic.BetaManagedAgentsAgentToolset20260401Params`.

```go
defaults := anthropic.BetaManagedAgentsAgentToolsetDefaultConfigParams{
    PermissionPolicy: anthropic.BetaManagedAgentsAgentToolsetDefaultConfigParamsPermissionPolicyUnion{
        OfAuto: &anthropic.BetaManagedAgentsAutoPolicyParam{},
    },
}
perTool := []anthropic.BetaManagedAgentsAgentToolConfigParamsUnion{
    {OfWebFetch: &anthropic.BetaManagedAgentsWebFetchToolConfigParams{Enabled: anthropic.Bool(false)}},
}
toolset := &anthropic.BetaManagedAgentsAgentToolset20260401Params{
    DefaultConfig: defaults,
    Configs:       perTool,
}
```